A property-management company is drawing up an agent that will handle maintenance requests. The architect has chosen Claude Managed Agents and pencils in one step where the agent clicks through a vendor's desktop scheduling program, using the `computer_toolset_20260801` entry she saw in a colleague's code.

That entry doesn't carry over. The computer use toolset and the browser use toolset (`browser_toolset_20260801`) are client toolsets: single `tools` entries that declare a fixed set of Anthropic-defined member tools, which the application runs. They are Messages API tools, and they aren't currently available as agent tools in Claude Managed Agents.

Managed Agents provides its own built-in agent toolset, MCP toolsets and custom tools, so a design that stays there draws on those. To use either client toolset for the scheduling step, she builds that step on the Messages API.